The built-in Admin role in a Claude organization has firm limits in Claude Tag, the Team and Enterprise product that puts Claude in Slack channels. An Admin can't pair a Slack workspace, manage access bundles, open the Activity page or memory files, or set spend limits. Those tasks need an Owner, who sets spend limits on the Usage page. One exception exists on Enterprise, where a Claude Tag admin (a member whose custom role has the `Claude Tag Admin` permission) can also manage access bundles.